**We want Claude Sonnet 5.6 at a lower effort level via Messages API requests on Bedrock, but I can't find it under Amazon Bedrock. Where is it listed, and is it the only model in that situation?**

Look under Amazon Bedrock (bedrock-runtime). For Messages API requests, effort on Claude Sonnet 5.6 is listed there and not for Amazon Bedrock. Six other models follow the same pattern: Claude Fable 5.2, Claude Mythos 5.2, Claude Opus 5.6, Claude Opus 4.6, Claude Opus 4.5 and Claude Sonnet 4.6.

Effort sets how many tokens Claude spends on a response, and Messages API requests pass it as `output_config.effort`. The gap concerns the Messages API only: all seven models do appear in the effort list for Managed Agents on Amazon Bedrock.